Tom's three-person design studio keeps its books in one program, takes payments through another and sends contracts for signature through a third. When he reads that many new integrations were added to Anthropic's offering for owners, he wonders whether the companies that were there at the start are still involved.

They are. In announcing the new workflows and integrations for Claude for Small Business, Anthropic thanked what it called its "original, and continued, partners." There are seven: Intuit QuickBooks, PayPal, HubSpot, Canva, Docusign, Google Workspace and Microsoft 365. These partners date from the product's original launch in May and continue alongside the 27 new integrations, so Tom can compare his studio's tools with that list of seven first.